A Claude Code user who has already onboarded wallets in Tres Finance still needs the platform to collect their on-chain data. Tres calls that collection run a "Commit", and the TRES Finance plugin includes a skill for starting one. Before it can be used, the TRES Finance MCP at https://ai.tres.finance/mcp has to be connected. The skill is named tres-data-collection-commit, and its file is published with the rest of the plugin in the anthropics/claude-plugins-community repository on GitHub.